Quotes, escapes and multi-line text can all appear inside the strings of a Claude API JSON response, since JSON strings may contain any character. A shell script that picks values out with regex matching fails on such content, which rules out `grep` and `sed` for reading these responses. The parser to pipe the response into is `jq`, as in this line, where `$response` holds the body returned by cURL:

```bash
output_tokens=$(echo "$response" | jq -r '.usage.output_tokens')
```